Onfire's proprietary external data, as its Claude marketplace listing describes it, has four components. The first is the public footprint of 50M+ engineers. The others are community and event activity, granular technographics (detailed data on the technologies that companies use), and real-time buying signals. Onfire states that those buying signals include ones from users who post anonymously. This data feeds Onfire's Account Intelligence Graph.